You don't have to send a request twice to see both what Claude wrote and which headers came with the reply. With the Anthropic TypeScript SDK, append `.withResponse()` to the call and pull two values out of the result.

```typescript
const client = new Anthropic();

const { data: message, response: raw } = await client.messages
  .create({
    max_tokens: 1024,
    messages: [{ role: "user", content: "Name three rivers." }],
    model: "claude-opus-5-6"
  })
  .withResponse();

const headerValue = raw.headers.get("X-My-Header");
const content = message.content;
```

The body has been read and parsed before this non-streaming call resolves, so `message.content` is ready to use. An error status throws an `APIError` instead.